A demand letter in the claude-for-legal litigation-legal plugin can lead to a new matter. Once the draft and checklist exist, the demand's materiality is assessed using a heuristic, and the user is offered the option of creating a matter. On acceptance, the work passes to the `matter-intake` skill with fields already filled in. This is the ninth and final step of demand-draft.